**I want a Terraform module to list every channel where Claude Tag is set up, plus all our Bundles. Are there data sources for lists, or only single lookups?**

Both exist. The Anthropic Terraform provider pairs each singular Claude Tag data source with a plural one:

| Single item | List |
| --- | --- |
| `anthropic_beta_claude_tag_slack_channel` | `anthropic_beta_claude_tag_slack_channels`: channels set up in a workspace |
| `anthropic_beta_claude_tag_slack_workspace` | `anthropic_beta_claude_tag_slack_workspaces`: your workspaces that are set up |
| `anthropic_beta_claude_tag_bundle` | `anthropic_beta_claude_tag_bundles`: your organization's Bundles |
| `anthropic_beta_claude_tag_bundle_target` | `anthropic_beta_claude_tag_bundle_targets`: a Bundle's targets |

A Bundle target is what attaches a Bundle to a channel or workspace. For your module, use `anthropic_beta_claude_tag_slack_channels` and `anthropic_beta_claude_tag_bundles`. The Claude Tag API is in beta and for Claude Enterprise organizations only.